**Q: What gets written to the config once the corporate-legal interview has asked about my role and my connected tools?**

After Part 0, the opening stage covering who uses the plugin and what's connected, the cold-start interview skill of Anthropic's corporate-legal plugin (anthropics/claude-for-legal repository) tells Claude to write three sections to the config:

```
## Who's using this
## Available integrations
## Outputs
```

They go immediately after the first section of the config, following the plugin's template. These sections drive two things across every skill in the plugin: the choice of work-product header placed on outputs, and feature-fallback behavior, meaning what a feature does when a connector it needs isn't available.